Two colleagues at a youth literacy nonprofit need very different things on the same afternoon. The executive director has to brief her leadership team on how fundraising is going overall. The donor relations associate wants to look closely at one gift that came in yesterday. Fundraise Up presents its Claude marketplace plugin, Fundraise Up for Organizations, as suited to both ends of that range. The listing offers "a quick fundraising pulse check" or a way to "dig into the details," and it describes uses running "From a leadership briefing to a closer look at a single donation." The method it gives is the same in each case: "start with a question and build from there." The director might open by asking about overall results, and the associate by asking about that one donation.